**Q: I loop over a slice of `MessageParam` in Go to pull out the user's blocks and log who said what. How do I tell roles apart in v2 of the Claude SDK?**

Check which union field is set. The Go SDK v2 (API version `2026-10-21`) removed the `MessageParamRole` and `BetaMessageParamRole` types along with their constants, so the v1 comparison has nothing to compare against:

```go
// v1
if message.Role == anthropic.MessageParamRoleUser {
	blocks = message.Content
}

// v2
if message.OfUser != nil {
	blocks = message.OfUser.Content
}
```

`OfAssistant` and `OfSystem` identify the other roles. For logging, where you want the role's name, call `message.GetRole()`. It returns a pointer to the role as a `string`, and it returns `nil` when no field is set, so test the pointer before you dereference it.